**Q: I'm building a footnote renderer. For plain text documents, which fields on a Claude API citation give me the quote and the source name?**

Use `cited_text` for the quote and `document_title` for the name. When Claude cites a plain text document, the citation has `"type": "char_location"`. Its `cited_text` is the passage quoted from the document, and its `document_title` repeats the `title` you set on the document block.

```json
{
  "type": "char_location",
  "cited_text": "Points expire 12 months after they are earned. ",
  "document_title": "Loyalty Program Details"
}
```

The `char_location` type belongs to plain text documents. PDFs return `page_location` citations and custom content documents return `content_block_location` citations, so check `type` if you mix document kinds.